**Do archived workspaces eat into our quota?**

*Over a few years we've piled up hundreds of archived workspaces in our Claude Platform organization, and I'm worried they're pushing us toward some ceiling. What counts?*

Archived workspaces don't count. By default, each organization can have up to 1,000 workspaces, and two things are left out of that total: archived workspaces and the default workspace. An organization with 400 archived workspaces, the default workspace, and 200 others has used 200 of its 1,000.

At the limit, creating another workspace returns a `400` error with the message `Workspace limit reached`. The 1,000 figure is a default, so an organization that needs more should contact its account team.